Mei starts Claude Code with her MCP servers and a backup model configured, then sends the session to the background. On her old version the worker lost its servers after a respawn and failed outright under overload, so she avoided backgrounding anything important.

Two releases removed the reasons for that caution. Claude Code 2.1.143 (May 15, 2026) made `/bg` preserve `--mcp-config`, `--settings`, `--add-dir`, `--plugin-dir` and `--strict-mcp-config`, so backgrounded sessions kept their MCP servers and settings across respawn. It also made both `/bg` and detaching with `←` preserve `--fallback-model`, so a backgrounded worker degraded to the fallback model on overload instead of hard-failing.

Version 2.1.144 (May 19, 2026) covered folders added mid-session: `/bg` and `←`-detach preserved directories added with the `/add-dir` command. Mei needs 2.1.144 to get all of these.